A workflow that gets repeated, a task made of several steps, or a method that must be applied the same way on each run is a good match for a Skill in the Claude apps. A Skill records the steps, their order and the methodology, which lets Claude run the work consistently. Needs of a different kind, such as keeping reference materials or long-term context, are better handled by a Claude project, which stores knowledge instead of defining a process.